**Exercise: spot the flaw in a browser agent's deployment**

Each item describes part of a deployment that uses the browser toolset, a beta class in Anthropic's Python and TypeScript SDKs through which Claude operates a browser. The driver is the code that controls that browser. Find the problem, then read the answer.

**1. The container's egress policy, its set of outbound network rules, blocks private IPv4 ranges and allows everything else.**
Several rules are missing. Link-local ranges need blocking too, including the cloud metadata address `169.254.169.254`, and both kinds of range must be blocked for IPv6 as well. Outbound traffic should be limited to the hosts the task needs, and DNS to the container's resolver. Where rules match IP addresses, resolve the allowed hostnames at container start.

**2. The driver catches a download exception and puts its message in the `error` field of the `download_failed` state change.**
The message may carry the file's path or the URL. Use a fixed phrase for `error`.

**3. Downloads go to a directory that is also the working directory of Claude's shell tool.**
The download directory has to stay out of reach of other tools Claude can call, whether a shell or a file tool. Create it yourself with mode `0700`, and give its mount the options `noexec,nosuid,nodev`.

**4. After each download, the application appends the file's contents to the conversation automatically.**
A person should make that decision. Until someone does, the file is neither read into the conversation nor run.